**Q: Zoom token request returns 404 or an HTML page. What do I check?**

Check which endpoint your code is calling. The OAuth runbook in the partner-built Zoom plugin for Claude, kept in the anthropics/knowledge-work-plugins GitHub repository, treats a 404 or HTML response to a token request as a sign to verify the URL.

Zoom OAuth is split across two separate endpoints, according to the runbook:

- Authorize URL: `https://zoom.us/oauth/authorize`
- Token URL: `https://zoom.us/oauth/token`

The runbook's sample token requests, both the S2S request and the user auth-code exchange, are POSTs to `https://zoom.us/oauth/token`. One of its quick probes for a working setup is that the token endpoint returns JSON containing `access_token`.